**Q: We have a Claude Team plan plus a separate Console org. Can I just verify the domain, flip on SSO and sort out the rest later?**

Prepare first. Before setting up single sign-on (SSO) for a Claude or Claude Console organization, complete any necessary prerequisite steps, such as merging organizations. Testing, communication and planning should also happen before you enable domain verification and SSO.

A merge links your Console organization to the Team plan's parent organization, the entity that stores shared SSO settings. Check platform.claude.com/settings/identity, since access there means that it's already linked. If it isn't, an Owner on the Team plan initiates the merge, because Console organizations can't. Merging requires verified domains in the parent organization, so the order is to plan, verify the domain, merge and then set up SSO.